**If I update a Claude API cloud environment and leave out `packages`, will my package list get wiped?**

It won't. For the beta environments resource, the request fields of a `cloud` config default to null, and on update any field that you omit keeps its existing value. Leaving out `packages` preserves the current package configuration, and leaving out `networking` preserves the current network policy.

The same rule holds one level down, in the parameters of the `limited` network policy. Its fields (`allowed_hosts`, `allow_mcp_servers` and `allow_package_managers`) also default to null, and those omitted on update stay as they were. An update therefore only needs to carry the fields that you intend to change.